**`x-mcp-header` and older MCP clients**

`x-mcp-header` annotates a tool parameter so that its value is mirrored into an HTTP header, where load balancers and gateways can read it without parsing the JSON body. SEP-2243, the Model Context Protocol (MCP) proposal created 2026-02-04 for the Streamable HTTP transport, states what happens with older clients that do not support the extension. They still function. They do not, however, provide the header-based routing benefits, and a server may depend on those benefits. Clients implementing the version that includes the specification MUST support it.